**`deletion_protection` and replacing an `anthropic_skill`**

`deletion_protection`, which defaults to `true` on `anthropic_skill`, has to be off before two particular edits in the Anthropic Terraform provider: a new `display_name`, or a new `name` in `SKILL.md`. Either edit replaces the skill, and replacing it deletes all of its versions. A plan containing such an edit fails while protection is on. Because the provider takes the setting from state, apply the change below first and make the edit in a later apply.

```hcl
deletion_protection = false
```